A veterinary appointment platform keeps a table of clinics in its database. As clinics begin linking their Claude accounts for billing, the developer needs something on Anthropic's side that means "this is Riverside Clinic," and she assumes each clinic must create it.

Claude Platform OAuth (beta) uses a user profile for this. A user profile is a record standing for one customer, and it lives in the developer's own Claude organization, her company's organization account with Anthropic, rather than in the clinic's. User profile requests go to the Claude API at `https://api.anthropic.com`.

When a clinic links, a connection record ties the clinic's Claude organization to that user profile. The profile has to be valid for the request: a `user_profile_id` that isn't an active user profile in her organization is a cause of `invalid_request` from the pushed authorization request and token endpoints.